Splitting a large Terraform file for a warehouse inventory assistant, a developer worries about resource blocks going missing in the move. Each important block carries this guard:

```hcl
lifecycle { prevent_destroy = true }
```

That guard stops working once its block is deleted. The Anthropic Terraform provider's `deletion_protection` argument, on by default for resources such as `anthropic_workspace` and `anthropic_skill`, survives that mistake. The provider reads the setting from Terraform state, so protection holds after the block is gone, and the plan fails without destroying anything.

The same design affects deliberate removals. State still says the resource is protected until an apply changes it, so a single apply can't switch protection off and destroy the resource together. To retire a resource, he applies `deletion_protection = false` first and destroys it in a separate run.